Priya, office manager at a small architecture studio, is done negotiating and wants to know which ordinary contract terms will affect daily work after signing.

The SaaS example for the contract-review skill in Anthropic's Small Business plugin lists these under green "Key terms to note." For its sample contract, there are four:

- **Payment:** Billing is monthly and auto-charged, so the credit card must stay current or service suspends immediately.
- **Data portability:** Data can be exported at any time and for 30 days after termination, so the export should be planned before cancellation.
- **Governing law:** California law applies, and disputes go to Santa Clara County courts.
- **Uptime SLA (service level agreement):** The commitment is 99.5% monthly, and credits are issued as account credits, not cash.

Priya can look for the same four topics in her own agreement.